**Q: We're switching the Claude model behind our app. Can I assume the new one returns the same refusal categories as the old one?**

Look it up before assuming so. A refusal category is the value Claude Platform uses to classify a declined request, and Anthropic's refusal categories reference lists, for each value, the models that return it.

To check a migration, go through the category values and note which ones name your current model and which ones name the model you're moving to. If a value turns up only for the new model, your code may have no handling for it yet. The same reference also describes what each value covers and how to handle it, so you can fill that gap from there.